Search and fetch are the two halves of the web tooling built into Claude Managed Agents (beta), Anthropic's managed harness for autonomous agents. Search queries the web, while fetch retrieves the content found at a URL. A developer may narrow their reach with a list of domains, written either as an allowlist of permitted domains or as a blocklist of excluded ones. Adding such a restriction is optional.